**`syncClaudeAiSkills`, `syncClaudeAiPlugins`, and `disableClaudeAiConnectors`**

These three keys in Claude Code managed settings keep extensions from Claude Desktop on third-party (3P) out of Claude Code in a terminal. Without them, Claude Code 2.1.359 or later, paired with Claude Desktop 20.24353.0 or later on the same model provider and account, loads the user's skills and plugins and, unless the Enterprise Admin Console is used, can load remote managed MCP servers. An administrator adds:

```json
{
  "syncClaudeAiSkills": false,
  "syncClaudeAiPlugins": false,
  "disableClaudeAiConnectors": true
}
```